Kwame is updating a helpdesk bot's shared helper that wraps tool outputs for Claude. The old helper always sets an error flag to true or false. He has added the newer state field next to it so that both are covered.

That combination is not allowed in the Claude Messages API: a `tool_result` block cannot send `status` and `is_error` together. Kwame picks one per result. If he sends no `status`, the tool call ends as `failed` when `is_error` is true and as `completed` otherwise, so the old helper's output already has a defined outcome. These two blocks end the call the same way:

```json
{"type": "tool_result", "tool_use_id": "TOOL_USE_ID", "is_error": true, "content": "Ticket not found."}
```

```json
{"type": "tool_result", "tool_use_id": "TOOL_USE_ID", "status": "failed", "content": "Ticket not found."}
```

Wherever the helper sets `status`, it must drop `is_error`.